`/pre-meeting`, the review prep skill in Anthropic's Claude for Financial Advisors plugin, tells Claude to look for the portfolio analytics platform's tools (for example BlackRock Advisor Center) even if the advisor says nothing is connected. When the tools are there, the analytics are part of the prep and are not presented as an offer. If they need a new saved portfolio, the one thing they wait on is the advisor's agreement to that save. When the platform isn't connected, Claude omits it entirely, with no "pending" marker and no gap line.